**`IMeetingBOController` and `SetEvent` in the Zoom Windows Meeting SDK**

`IMeetingBOController` is the breakout room controller on which a listener gets registered. The partner-built Zoom plugin's example in Anthropic's knowledge-work-plugins repository obtains it from the meeting service, returns early if it is null, and then passes `SetEvent` a `BOControllerEventListener`, the example's implementation of `IMeetingBOControllerEvent`:

```cpp
IMeetingBOController* boController = meetingService->GetMeetingBOController();
if (!boController) {
    std::cerr << "[BO] ERROR: Failed to get BO controller" << std::endl;
    return;
}

BOControllerEventListener* boListener = new BOControllerEventListener();
boController->SetEvent(boListener);
```